Sofia looks after the Macs at an animation studio and pushes Claude Code's configuration to them through a macOS managed preferences profile. She set two cleanup periods there, and after the latest update they seem to have no effect.

The placement of the two keys is what matters. Claude Code 2.1.345 changed macOS managed preferences profiles so that these keys are ignored again when they sit under `Settings`, as they were before 2.1.341:

```
cleanupPeriodDays
desktopSessionCleanupPeriodDays
```

Sofia wrote her profile while the Macs ran a version between those two releases, and she put both keys under `Settings`. The fix is to set them outside `Settings`. She edits the profile, moves `cleanupPeriodDays` and `desktopSessionCleanupPeriodDays` out of that section, and sends the updated profile to the studio's Macs.